**Where should the marker go to cache Claude's reasoning?**

A developer building a Claude API agent wants the model's earlier reasoning served from the prompt cache and looks for a place to attach `cache_control` to it. There is no such place, and none is needed. When the next call returns a tool result together with the previous assistant turn, the reasoning is stored alongside the other request content, with or without explicit markers. This indirect route is how thinking blocks get cached, since they cannot be marked directly.